# Following one Claude Haiku 5.5 session at the default compaction trigger

A 45-request conversation on the Messages API shows where long context prices apply. The figures are from Anthropic's October 21, 2026 test on Claude Haiku 5.5, which used prompt caching (5-minute cache), no tools, one-word assistant turns and compaction at a token threshold, a feature that condenses the history into a summary when the prompt reaches a set size.

**Growth.** The session opens with a 5,000-token system prompt, and every user turn adds 10,000 tokens of filler. Early requests fall under the prices for prompts up to 100,000 tokens.

**The stretch above 100,000.** The default trigger is 150,000 tokens, so nothing compacts when the prompt crosses 100,000. Replies in this stretch are billed at long context prices. Each session had 15 of them among its 45 replies.

**Compaction.** It ran at the first request whose full prompt reached the trigger, counting cached and uncached parts alike: system prompt, cache reads and cache writes. The summary and the reply are each priced by the size of their own prompt. At the default, all 3 summaries per session were written from prompts over 100,000 tokens.

**Average cost.** From the request after the first compaction through the last compaction, the default cost $0.00605 USD per request. A 90,000-token trigger cost $0.00181 USD, and the minimum trigger of 50,000 cost $0.00166 USD. Most of that gap comes from the price tier. Had every prompt been billed at the prices for prompts up to 100,000 tokens, the default would have cost $0.00206 USD per request, and the 90,000 trigger would have saved 12%.